A property-management company reaches Claude through Microsoft Foundry and plans a nightly job that pulls down a copy of each uploaded lease-drafting package. A sister company on Google Cloud wants the same packaging approach.

The packages are Agent Skills, folders of instructions, scripts, and resources that extend Claude. Using them takes credentials for the Claude API or for a cloud platform that offers Skills. The feature is stable on four platforms: the Claude API, Claude Platform on AWS, Claude Models on Google Cloud (Anthropic managed), and Microsoft Foundry.

Foundry carries two restrictions. Skills work only on Hosted on Anthropic deployments, so the deployment type needs checking first. Foundry also lacks support for the skill version download endpoint, `GET /v1/skills/{skill_id}/versions/{version}/content`, so the nightly job cannot depend on that call there. The sister company can use Skills through Claude Models on Google Cloud (Anthropic managed).